A procurement manager is preparing a long vendor comparison for a coding assistant. He asks how a large bank settled on its choice and how hard the call was.

For Capitec, one of South Africa's largest banks by client volume, Group CIO Andrew Baker described it as easy. In Anthropic's customer story on Capitec he said: "From a software development perspective, Anthropic was way ahead. The decision to use Claude wasn't even a decision." That is Baker's own assessment. The story explains how the choice came about. Once its guardrails were in place, Capitec let people choose their own tools. Engineers chose Claude Code, and many were asking for it before the bank rolled it out. HR, marketing and the rest of head office moved to Claude Enterprise the same way. Developers work in Claude Code through Claude Enterprise, while Capitec's own servers reach Claude through Amazon Bedrock.